When a call to `POST /v1/messages/batches/{message_batch_id}/cancel` on the Claude API succeeds with status 200, the body describes the batch. In the example response it carries an `id` such as `msgbatch_013Zva2CMHLNnXjNJJKqJ2EF`, the timestamps `created_at`, `cancel_initiated_at`, `ended_at`, `expires_at` and `archived_at`, a `processing_status`, the `request_counts` totals and a `results_url`. Its `type` field reads `"message_batch"`. The JSON object with these fields is called a `MessageBatch`.